**ActiveCampaign connector: tool count and coverage**

The ActiveCampaign connector for Claude offers 390+ tools, according to its listing in the Claude marketplace. The listing names five areas that the tools cover: campaigns, automations, contacts, deals, and reporting. It gives four uses for them, which are running campaign reports, auditing automations, checking audience health, and reviewing the pipeline. The listing says all of this is "grounded in your account data."